Web search remains possible for an agent hosted on Amazon Bedrock, though not through the built-in tool that Claude API agents use. Take a coding agent in Claude Managed Agents (beta) that occasionally looks up a library online. Its toolset on Amazon Bedrock has neither `web_search` nor `web_fetch`. For those searches, the agent can go through Amazon Bedrock AgentCore Gateway to reach AWS's Web Search Tool.